Unused credits bought directly from Anthropic are refunded when a user upgrades in place from Claude Pro, Max, or Ultra to the Team plan. The rule covers whatever remains unused at the time of the upgrade. Its condition is the purchase channel: it applies to credits that the user bought directly from Anthropic.